# Environments, agents and sessions: three resources, three endpoints

Running work on Claude Managed Agents involves three kinds of object, each created by a `POST` request. All three can be made with plain HTTP calls to `https://api.anthropic.com`, so a developer with cURL and no SDK can create them directly. What follows describes the `managed-agents-2026-04-01` beta.

The **environment** comes from `POST /v1/environments`. Its body pairs a `name` with a `config`, which gives the environment type and its networking:

```json
{
  "name": "my-dev-env",
  "config": {
    "type": "cloud",
    "networking": { "type": "limited", "allow_package_managers": true, "allow_mcp_servers": true }
  }
}
```

The **agent** comes from `POST /v1/agents`. It owns the `model`, the `system` prompt and the `tools`, all of which are top-level fields of that request.

The **session** comes from `POST /v1/sessions` and ties the other two together by ID:

```json
{
  "agent": { "type": "agent", "id": "agent_abc123", "version": 1 },
  "environment_id": "env_abc123",
  "async_tools": { "type": "enabled" }
}
```

The API answers with a session ID resembling `sesn_abc123`.

Notice that this session body contains no model, prompt or tool list. It refers to the agent that holds them. The example uses the object form of `agent`, which names version 1. A bare string, `"agent": "agent_abc123"`, is accepted as well and carries only the ID. For a session that must depart from the agent's `model`, `system` or `tools`, there is the `agent_with_overrides` form of the same field, whose overrides apply to that session alone.